**Q: How does search in the BiggerPockets plugin for Claude pick results, and can I check where an answer came from?**

Results combine two kinds of matches: semantic matches, which are based on meaning, and keyword matches, which are based on the words themselves. Each result is labeled with four things: its source, title, link, and relevance score. Those labels let you follow any answer back to the original thread. The search covers BiggerPockets' library of forum discussions and blog articles, accepts natural language, and is available to all BiggerPockets members.